One remedy covers two failures in Claude structured outputs: make the schema less complex. The first failure is the 180-second compilation timeout, which very large compiled results might hit even after the explicit check passes. The second is a 400 response saying `Schema is too complex for compilation.` The compiled result can grow out of proportion through the combined effect of nested objects, tool count, union types, and optional parameters. On Claude 5.5 and earlier models, some of the rules and limits are not the same.